"Power your AI with firm-wide relationship intelligence" is a tagline found among the plugins in the Claude marketplace on claude.com. The wording points to knowledge of relationships held across a whole firm, such as who knows a key prospect. The plugin that presents itself with this line is Introhive, whose marketplace entry is aimed at professional services firms and describes the Introhive MCP Server.